# Questions about allowlists in the Claude for Office add-in

*Can `disabled_features` restrict a feature to approved documents?*

It cannot. That key is a flat list in which a feature is on or off for everyone, as with `disabled_features='skills.authoring'`. The add-in's statement-based setting, `access_policies`, has the same off switch and adds three abilities: turning a feature off on certain documents only, permitting it on approved documents only, and attributing a block in UI copy and telemetry with a per-statement `description` and source.

*What does an allowlist look like?*

This statement lets the add-in run on documents carrying either of two Microsoft Purview sensitivity labels, each given by its GUID:

```json
{
  "effect": "allow",
  "action": "addin.access",
  "resource": {
    "type": "open_file",
    "identifiers": [
      { "type": "mip_label_guid", "equals": "<general-guid>" },
      { "type": "mip_label_guid", "equals": "<public-guid>" }
    ]
  }
}
```

*Why would unlabeled documents be blocked after adding it?*

The first `allow` for an (action, resource type) pair flips that pair to default-deny. From then on, only files matching an `allow` get through, and unlabeled files no longer do. A matching `deny` still overrides a matching `allow`.

*What can a `resource` refer to?*

At present it refers to a document, with `type` set to `open_file` or `uploaded_file`. The sensitivity label identifies either kind, and a file path can identify the open document. `type` is the extension point, where further resource types plug in without a new config key.

*How does an admin who can't run PowerShell find the GUIDs?*

They appear in the Purview compliance portal URL while a label is open for editing. Microsoft Graph Explorer also returns them for `GET /security/informationProtection/sensitivityLabels`.